**What's the first check my error handler should make on a failed call to Claude's PAR, token or revoke endpoints? I'm in Python.**

Check whether the body holds a string `error`. If it doesn't, go by the HTTP status. This applies to the pushed authorization request (PAR), token, and revocation endpoints of Claude Platform OAuth, which is in beta.

Most revocation refusals are HTTP 400 with JSON `error` and `error_description`. Status-only revocation refusals might not be JSON at all, and when they are JSON, `error` is an object, so testing that the key exists isn't enough.

```python
import json

def oauth_error(body: str):
    try:
        data = json.loads(body)
    except ValueError:
        return None
    error = data.get("error") if isinstance(data, dict) else None
    return error if isinstance(error, str) else None
```

When this function returns `None`, branch on the status code.